A tax preparer has been handed summaries before that said gains were "significant" or a gap was "large", which gave him nothing to work with. Others buried him in figures down to the cent. The tres-report-analyzer skill of the TRES Finance plugin for Claude Code sets style rules for the summaries Claude writes about TRES Finance XLSX reports, and three of them concern this. First, Claude is to use actual numbers from the data and avoid vague descriptions. Second, large numbers are rounded sensibly; the skill's example turns $1,234,567.89 into $1.23M. Third, the text uses no em-dashes or en-dashes, and Claude writes -- (two hyphens) in their place. A summary that follows these rules would give the preparer a real figure from the report, such as a rounded total, wherever it describes an amount.